A Go program that offers tools keeps exchanging messages with the Claude API until nothing is left to run, and the program itself executes every requested tool. The Anthropic Go SDK pattern has this outline:

```go
for {
	message, err := client.Messages.New(context.TODO(), anthropic.MessageNewParams{
		Model:     anthropic.ModelClaudeOpus5_6,
		MaxTokens: 1024,
		Messages:  messages,
		Tools:     tools,
	})
	if err != nil {
		panic(err)
	}
	messages = append(messages, message.ToParam())
	toolResults := []anthropic.ContentBlockParamUnion{}
	// for each anthropic.ToolUseBlock: switch block.Name { case "get_coordinates": ... }
	if len(toolResults) == 0 {
		break
	}
	messages = append(messages, anthropic.NewUserMessage(toolResults...))
}
```

A reply without a tool use block leaves `toolResults` empty, and that ends this unbounded tool-calling loop.